**Q: Does MCP refuse to do anything that helps weaker models? I heard it designs as if model limitations don't exist.**

That overstates it. The Model Context Protocol (MCP) design principle "capability over compensation" avoids adding permanent structure to work around model limitations that are likely temporary. The reasoning is that models improve faster than protocols evolve, so the limitation fades while the complexity remains.

The principle is explicitly not a license to ignore today's reality. Optional context that weaker models lean on and stronger models ignore is considered to cost nothing. The caution applies to permanent protocol structure whose purpose is to compensate for a shortcoming that models will probably outgrow.